**A response that arrives before the script has finished**

You ask `claude-opus-5-6` to rank customers by revenue, and the Claude API replies with no ranking yet. The script running in code execution called your database tool, so the API paused and handed the call to you. This is the normal midpoint of programmatic tool calling. The reply may include some text, the script itself in the `input.code` of a `server_tool_use` block with `"name": "code_execution"`, and a `tool_use` block for you to answer. Two top-level fields come with the pause:

```json
{
  "container": { "id": "container_xyz789", "expires_at": "2026-01-20T14:30:00Z" },
  "stop_reason": "tool_use"
}
```